**Is the settings payload required in this Claude Tag call?**

That depends on the operation. Setting up a Slack channel works with or without values attached, so a developer can supply a model or instructions in the setup request or leave them for later. Updating a channel or a workspace always needs the payload. In the beta Claude Tag API (Claude Enterprise only), that payload is the `settings` object: optional for Set Up Slack Channel, mandatory for Update Slack Channel and Update Slack Workspace.